**Claude can't find a tool that the integration offers**

Arjun, a data analyst, asks Claude Code in his terminal to delete stale dashboards through his company's analytics integration. Claude works with the integration's other tools but has none for deleting, although Arjun knows one exists.

His organization may have set that tool to `blocked`. Organizations can place per-tool controls on claude.ai connectors, which are MCP servers connected through claude.ai. Claude Code filters a blocked tool out before Claude sees it, so the tool is absent from Claude's tool list.

To confirm, Arjun runs `/mcp` and checks the connector's tools. In sessions where Claude Code fetches connectors itself (terminal, VS Code, JetBrains and Agent SDK sessions), that list still shows a blocked tool, marked `turned off by your organization`. If he sees that label, the restriction comes from his organization's settings.